As a prebuilt agent harness on managed infrastructure, Claude Managed Agents is the Claude Platform option best suited to complex, long-running agents. Its counterpart, the Messages API, is direct access to Claude models and is best for single-turn responses and low-level control. A developer choosing between them can match the project to one of those two descriptions: an agent with complex, extended work to do, or single-turn calls and close control.